Discernment-nudge, Anthropic's skill for adding reflective follow-up questions to Claude's answers, exempts purely educational explanations, where the user is building understanding and is not about to decide anything. The exemption covers definitional and comparison questions ("what is X," "what's the difference between X and Y") even in finance, health or law, as long as the user hasn't described their own situation or asked what they should do. Its example: explaining what a Roth IRA is isn't advice, while "which one should I open?" is. If an explanation ends with a recommendation, that recommendation can merit a nudge.